**Q: Client tools vs. server tools in the Claude API. What's the actual difference?**

Where the code runs. That is the primary way Claude's tools differ from one another. A client tool executes in your application: Claude asks for the call, your code performs it, and you report the outcome in a follow-up request. A server tool executes on Anthropic's infrastructure, so the execution isn't yours to handle.

As examples, a `get_weather` function you define is a client tool, and so are `bash` and `text_editor`. On the server side are `web_search`, `web_fetch`, `code_execution` and `tool_search`. When you pick up an unfamiliar tool, find out which group it belongs to first, since that tells you whether you need execution code.